A project's custom prompt, attachment count and claude.ai link can all be read from one object in the Claude Compliance API. The prompt is in `instructions`, the count in `attachments_count`, and the link in `href`, which may be null. Alongside them are `name`, `description` and the creation time `created_at`. The owning organization appears as `organization_uuid`, while the tagged ID in `organization_id` is marked deprecated. This object is the `ProjectRetrieveResponse`.